**Q: I run a data engineering team. When business users build things with AI, I assume we end up rewriting them from scratch. Is that how it goes with Prophecy DataGPT?**

Prophecy says it works differently. With its DataGPT plugin for Claude, data teams and IT review and approve AI-built workflows instead of rebuilding them, according to the company. Prophecy adds that those workflows are backed by open code in Git. Approval matters downstream as well: Prophecy says approved workflows can be rerun on new data the same way every time or put on a schedule, and that DataGPT's knowledge graph learns from every approved workflow.